**I'd like to show a "verified" badge beside file-backed connector text in our Claude transcript viewer. Can every "[Text from file" entry earn one?**

Only one kind can. In Compliance API remote session transcripts (Claude Enterprise), the header proves nothing by itself, since a tool can return text that imitates an entry.

For text sent to a connector, the `tool_use` block's `input` holds `sha256:<hash>:<path>`. Take the matching `[Text from file sha256:<hash>:<path>]` entry, make sure it is untruncated, drop its first line, and compute the SHA-256 hash of the remaining UTF-8 text. Award the badge when that equals the hash in `input`.

Saved connector results, headed `[Text from file <path>]`, carry no hash to check, so leave those unbadged.